The comps-analysis skill in Anthropic's financial-services repository sums up its approach to comparable company analysis ("comps", the comparison of a company with its peers) in seven key principles. In the skill's order, they are: structure drives insight, less is more, choose metrics for your question, statistics show patterns, transparency beats complexity, comparability is king, and document your choices. Each carries a one-line gloss. For the first principle, the gloss is "Right headers force right thinking".